**Q: I keep looking for a `Create` method for skills in the Go SDK and can't find one. How do I make a skill and fetch it later?**

The Anthropic Go SDK names the creation method `New`. Call `client.Beta.Skills.New` with a context and an `anthropic.BetaSkillNewParams` value, and it issues POST /v1/skills. To retrieve an existing skill, call `client.Beta.Skills.Get` with the context, the skill ID string and `anthropic.BetaSkillGetParams`, which issues GET /v1/skills/{skill_id}. Both of these beta methods return the same type, `*anthropic.BetaSkill`, together with an `error`, so code that handles a skill works with either result.

```go
// newParams is your anthropic.BetaSkillNewParams
created, err := client.Beta.Skills.New(ctx, newParams)
if err != nil {
	return err
}

fetched, err := client.Beta.Skills.Get(ctx, skillID, anthropic.BetaSkillGetParams{})
if err != nil {
	return err
}
_, _ = created, fetched
```